**About to merge a one-line credential change for a sandbox 403**

*Quick sanity check before I ship. Our Managed Agents sandbox script (`limited` networking) fails with another Claude organization's key. My patch mints an access token from the organization that runs the session and uses that. Good?*

Don't merge it. The guidance for the limited-sandbox Claude API restrictions in Managed Agents (beta) carries an explicit warning: another organization's key must not be replaced with an API key or an access token from the session's organization. Using a token in place of a key doesn't sidestep that warning. Find the calls that the restrictions affect and move them out of the sandbox. Where a call can't be moved, check whether you can trust the organization that owns its credential.